**There's no `overwrite` command in Claude's text editor tool. How does a full-file rewrite happen?**

*I see view, create, str_replace and insert, and figured `create` was for new files only.*

`create` covers both jobs. In the Claude API text editor tool (`text_editor_20250728`), it comes with `path` and `file_text`, and your handler writes `file_text` to that path whether or not a file exists there. Existing content gets overwritten, so create a backup first if the file already exists.

```json
{"command": "create", "path": "README.md", "file_text": "# My project\n"}
```

The order in the handler is: resolve the untrusted `path` and confirm that it is inside your project root, back up any existing file, write the new text, and return a `tool_result`.